Mei administers tooling for a game studio. She wants to remove all of Claude's read-only access to GitHub repositories while leaving its write access alone. Her first request named neither list in its body, and nothing changed.

That result is expected from Update Bundle Repositories, the beta Claude Tag API endpoint at `POST /v1/organizations/claude_tag/bundles/{bundle_id}/repositories`. A Claude Tag Bundle grants Claude access through two lists, `repositories` for write access and `read_only_repositories` for read-only access. A list that the request body leaves out stays unchanged. A list sent as null or as an empty array is cleared.

This body gives Mei what she wants:

```json
{
  "read_only_repositories": []
}
```

Sending `"read_only_repositories": null` has the same effect. She must not fill in `"repositories": null` as a placeholder, because that would clear the write-access list as well.